Granting write access to every `.ts` file in `src/` and its subdirectories needs only one pattern when Anthropic Sandbox Runtime (srt) runs on macOS:

```json
{
  "filesystem": {
    "allowWrite": ["src/**/*.ts"]
  }
}
```

The `**` crosses `/`, whereas a single `*` stops at it. For one character other than `/` there is `?` (`file?.txt` matches `file1.txt`), and for a character from a set there are brackets (`file[0-9].txt` matches `file3.txt`). These are git-style globs, close to what `.gitignore` uses.